# Code review: compaction settings on a tool runner

**Change under review** (Anthropic TypeScript SDK; `searchDocsTool` is an existing runnable tool):

```ts
const runner = anthropic.beta.messages.toolRunner({
  model: 'claude-sonnet-5-6',
  max_tokens: 1000,
  messages: [{ role: 'user', content: 'Find every page that mentions rate limits.' }],
  tools: [searchDocsTool],
  compaction: { type: 'summarize', instructions: 'Keep the page URLs found so far.' },
});
```

**Comment 1: remove `compaction`.** Compaction swaps the conversation for a summary, and a tool runner sends many requests in a loop. With this param set, each of them would compact again, so the param can't be set on a runner. Use `runner.compactBeforeNextTurn()` instead.

**Comment 2: the beta is missing.** Compaction on request belongs to the `compact-2026-09-04` beta, and the runner won't add that for you. Put it in `betas`.

**Comment 3: your instructions can stay.** `compactBeforeNextTurn()` accepts the same config that the `compaction` param of `messages.create()` takes, so the object moves over unchanged.

**Suggested version:**

```ts
const runner = anthropic.beta.messages.toolRunner({
  model: 'claude-sonnet-5-6',
  max_tokens: 1000,
  betas: ['compact-2026-09-04'],
  messages: [{ role: 'user', content: 'Find every page that mentions rate limits.' }],
  tools: [searchDocsTool],
});

for await (const message of runner) {
  if (message.usage.input_tokens > 100_000) {
    runner.compactBeforeNextTurn({ type: 'summarize', instructions: 'Keep the page URLs found so far.' });
  }
}
```

**Comment 4: repeated calls don't stack.** If another code path calls `compactBeforeNextTurn()` before the scheduled compaction has run, the newer call replaces the pending one, so the last config is the one in effect.

**Comment 5: watch `context_management`.** Should someone later add a `compact_*` edit to `context_management`, `compactBeforeNextTurn()` will throw. Adding such an edit through `setMessagesParams()` while a compaction is scheduled throws as well.